An integration developer named Lukas moves his department's records service to a new host and edits its address in the Claude settings. The form asks him to supply the secret headers once more, even though he entered them when he first set the connection up.

This prompt is intended behavior in Claude for Government. Release 2026.12.02.1 changed the **Connectors** card to ask for the headers again when an administrator changes the server URL of a connector that uses **Header (shared secret)**. The change was described for connectors with that option, and a new server URL is what triggers it. Lukas fetches the header names and values from wherever his team keeps them, types the new server URL on the **Connectors** card, and re-enters the headers when asked. For the next migration he gathers the headers before he starts editing.